**With the Claude Code Base Action, if I want to add one instruction but keep the default system prompt, I should use `--append-system-prompt` and not `--system-prompt`, correct?**

Correct. Both flags go in the `claude_args` input of the Claude Code Base Action. The `--append-system-prompt` flag appends your text to the default system prompt, which fits a single added instruction:

```yaml
claude_args: |
  --append-system-prompt "After writing code, be sure to code review yourself."
  --allowedTools "Bash(git:*),Read,Glob,Grep"
```

The `--system-prompt` flag is for setting a custom system prompt, as in the README's example for the prompt "Build a REST API":

```yaml
claude_args: |
  --system-prompt "You are a senior backend engineer. Focus on security, performance, and maintainability."
  --allowedTools "Bash(git:*),Read,Glob,Grep"
```